Invalid or unparseable model output breaks any program that reads it as data. The Claude API addresses this by letting you specify a JSON schema and holding Claude's response to it, a capability called structured outputs. When the response finishes normally, the result is valid and parseable; a refusal may not match the schema, and a response stopped at the token limit may be cut short. No extra tool has to be added, because the capability extends the response format and/or the tool parameter validation of the Messages API.